**Q: Cowork is desktop-only, right? So no way to check a task from my phone?**

Not quite. Claude Cowork is a mode in the Claude desktop app, but it can also run in the cloud. Running it there lets you start tasks and check on them from the web and from the Claude mobile app. Two conditions apply: the cloud option is in beta, and it is available on eligible plans only. If your plan qualifies, you could kick off a task in your web browser and look in on its progress later from the mobile app.